**`SKILL.md` in a Claude Code plugin**

`SKILL.md` is the file that defines a skill in a Claude Code plugin. Every skill has its own directory under `skills/`, and the file goes there, with frontmatter between `---` lines followed by the instructions. This is `my-first-plugin/skills/hello/SKILL.md`:

```markdown
---
name: hello
description: Greet the user with a friendly message
disable-model-invocation: true
---

Greet the user warmly and ask how you can help them today.
```

In a session, the skill is run as `/my-first-plugin:hello`.